**Our company has several Claude organizations under one parent. Can a parent-level key pull files from a member's personal plugin in one of the child organizations?**

Yes, if the key has the right scope. A key bound to your parent organization that carries `read:org_audit` or `read:compliance_org_data` can use the Claude Enterprise Plugins API to download the files of plugins in members' personal marketplaces. It can do so in any organization under that parent, as long as that organization has access to the Plugins API. Name the target with the `organization_id` query parameter:

```
GET /v1/organizations/plugins/{plugin_id}/versions/{version}/content?organization_id={organization_id}
```

For `read:compliance_org_data`, the Compliance API must be on. A `read:plugins` key can't do this across organizations, because it is limited to the organization it was created in.